While reading firewall logs, Sana, a network engineer, sees the Claude desktop app contacting `claude.googleapis.com`. That surprises her, because a colleague had put a region and a custom address into the app's settings.

Nothing is broken. The company runs Claude Desktop on 3P (19.9903.0 or later) with Claude Models on Google Cloud (Anthropic managed), the Claude API operated by Anthropic and billed through Google Cloud. For this provider, the app sends requests to the `global` location at `claude.googleapis.com`. It does so even if `inferenceVertexRegion` or `inferenceVertexBaseUrl` is set, so her colleague's entries don't change the destination.

Every workspace on this service also has `global` as its default inference geography, and that setting is read-only. An organization that wants to select a region for inference uses Google Cloud's Agent Platform (formerly Vertex AI), which Google manages, instead.